**Is there a Claude plugin for email work with Resend? What does it cover?**

Yes. The Resend plugin, listed in the Claude plugin marketplace, provides agent skills for working with Resend to send and receive emails. Its marketplace listing sums it up as "Send and receive emails, build with React Email, follow deliverability best practices."

Five areas are covered by the skills: email API integration, an agent inbox, the CLI (command-line interface), React Email components, and deliverability best practices. Besides those skills, the plugin includes the Resend MCP server, so installing the Resend plugin brings both the email skills and the server in one package.